**5-minute and 1-hour cache durations for Claude through Google Cloud**

Five minutes is the default duration for a cached prompt when Claude is called through Anthropic's managed offering for Google Cloud projects. A developer who wants a longer duration has a 1-hour option. Caching can be automatic, or the developer can place explicit cache breakpoints, and cache diagnostics are offered alongside both. These options belong to prompt caching, which the Messages API supports on Claude Models on Google Cloud (Anthropic managed).